**Cross-Command Communication pattern**

Cross-Command Communication is a pattern in which Claude Code slash commands signal each other through a marker file. It comes from the advanced-workflows reference of the command-development skill in Anthropic's plugin-dev plugin. One command, declared with `allowed-tools: Write`, creates a flag such as `.claude/feature-complete.flag`. Other commands look for that flag before acting. The release-notes template, which declares `allowed-tools: Read, Bash(git:*)`, performs the check like this:

```markdown
Checking for completed features...

if [ -f .claude/feature-complete.flag ]; then
  Feature ready for release notes
fi

[Include in release notes]
```